An online bookshop uses a scheduled agent run to draft restocking notes. After two merges, the developer finds two copies of the new agent and two copies of its schedule.

The pipeline runs `ant apply`, the `ant` CLI command (version 1.30.0 or later) that creates and updates Claude API resources from files. It manages only what is listed in `claude-lock.json`, the lockfile recording the ID each file created. The first run's lockfile never reached the default branch, so the next run created the new resources again, scheduled deployments included.

The same cause has a second symptom. If the first run also updated an existing resource, the next run refuses to apply instead of duplicating.

Prevention is the same in both cases: every CI run must get its updated `claude-lock.json` committed to the default branch. On GitHub, rules that block direct pushes to that branch are one thing that stops it.